# Design note: preparing an MCP server to sit behind a Claude Enterprise MCP tunnel

An MCP tunnel install includes a proxy that passes connector requests to MCP servers on your network. Each server has a route: a name, which appears as the subdomain of the connector URL, and an internal URL. Five decisions made before launch avoid common proxy errors. For a research preview tunnel in claude.ai, this guidance applies only on release 3.0.0 or later.

**Route name.** Use hyphens, as in `docs-mcp`, and no underscores. A wildcard certificate doesn't cover an underscore, so such a route produces repeated `tls handshake failed` lines. Renaming later changes the connector URL, which means applying the change and adding the connector with the new URL.

**Allowed hosts.** The `Host` header that reaches the server holds the host and port of the route's internal URL. A server that refuses that header answers 421, so put the value, for example `docs-mcp.example.corp:8080`, in its allowed hosts.

**Public URL.** If the server derives its public URL from `Host` or forwarding headers, write the tunnel hostname into its configuration. The proxy adds no forwarding headers, and it strips `Cookie`, `Forwarded`, `X-Forwarded-*`, `X-Real-IP`, and similar request headers.

**Connector path.** Enter the final path in the connector URL, trailing slash included where the server uses one. That is the fix when the server answers 301, 302, 307, or 308.

**Egress on Helm.** When the chart's egress policy is on, the top-level value `networkPolicy.egress.mcpServers` must include the server. An empty list needs care: the default rule allows all pods in the release's namespace, and the first entry ends it. Add your other servers in the same edit.